**Design note: storing prompt caching prices per Claude model**

Our cost estimator needs prompt caching rates for Claude Opus 4.6 today and for other Claude models later. Prompt caching is billed as cache writes, with a 5-minute rate and a 1-hour rate, and as cache reads. Prices are per million tokens (MTok).

For Claude Opus 4.6 the stored values are:

| Item | Price per MTok |
| :--- | :--- |
| Input | $5 |
| Output | $25 |
| 5-minute cache write | $6.25 |
| 1-hour cache write | $10 |
| Cache read | $0.50 |

The estimator also records the Batch API discount, which takes 50% off input and output.

*Decision.* The cache read rate is kept as a per-model field and is never a global constant. The $0.50 read price on Claude Opus 4.6 equals 10% of its base input price, but that ratio does not carry over to every model:

- Reads cost 2.5% of base input on Claude Fable 5.2, Claude Mythos 5.2, Claude Fable 5.1, and Claude Mythos 5.1.
- Reads cost 5% on Claude Opus 5.6, Claude Opus 5.5, Claude Sonnet 5.6, and Claude Sonnet 5.5.
- Reads cost 10% on other models, Claude Opus 4.6 among them.

*Consequence for migration.* Claude Opus 5.6 has base prices of $4 for input and $20 for output per MTok, below the $5 and $25 of Claude Opus 4.6. Its cache reads come to 5% of $4, or $0.20 per MTok. An estimator with a hard-coded 10% would report $0.40 and overstate that line by a factor of two.